**Briefing: the macOS reference map in the Zoom plugin**

The Zoom plugin is a partner-built Claude plugin kept in the GitHub repository anthropics/knowledge-work-plugins, under `partner-built/zoom-plugin`. Its README describes it as a plugin for planning, building and debugging Zoom integrations, one that routes users into the right Zoom references without making them read the whole documentation tree first.

One of those routing files belongs to the plugin's video-sdk skill and covers the Zoom Video SDK on macOS. It is titled "macOS Reference Map" and is stored at `partner-built/zoom-plugin/skills/video-sdk/macos/references/macos-reference-map.md`.

*Where it points.* Under the heading "Docs anchors", the map lists two links to Zoom Video SDK documentation for macOS:

- Integration docs: https://developers.zoom.us/docs/video-sdk/macos/
- API class index: https://marketplacefront.zoom.us/sdk/custom/macos/annotated.html

The two links are on different hosts. The integration docs are served from developers.zoom.us, while the class index is served from marketplacefront.zoom.us.

*What it says to concentrate on.* The map singles out four areas of the macOS API:

1. Session context and lifecycle
2. Video/audio/share helpers
3. Delegate/event callback contracts
4. Chat/command and auxiliary helpers

Two of the four entries are groups of helpers, one for video, audio and share and another for chat, command and auxiliary functions. The remaining two concern the session itself and the contracts for delegate and event callbacks.

*What was crawled.* A closing crawl summary in the map records 242 reference pages crawled and 21 docs pages crawled, with 20 markdown files persisted from the docs crawl.